One newsroom, two desks, and a growing argument over a shared setup. The data desk's agent plots election results and keeps asking for more charting libraries. The interactive desk's agent builds small web pages for feature stories and wants front-end tooling. Each addition for one desk clutters the other's container.

Claude Managed Agents does not force a single setup. An environment is a reusable configuration template for spinning up containers in Anthropic's infrastructure, and a developer can create different environments for different use cases. The newsroom can keep one with a package set for data visualization and another with a package set for web development. Every session requires an `environment_id`, so each desk's sessions name the template built for their work.

If either environment uses `limited` (deny-by-default) networking, its `packages` setting needs `allow_package_managers: true`, or the request fails with a 400.